Isabel's video-editing assistant uses an MCP (Model Context Protocol) tool for rendering. Long renders get moved to the background automatically, and when one finished she had no list of the files it produced to show under the original request. Her app uses the Claude Agent SDK for TypeScript. Version 0.3.257 added an optional `resource_links` field to `task_notification` for an auto-backgrounded MCP tool call that completed. The field lists the files that the call returned by reference. To place them correctly, a host joins the notification to the call via `tool_use_id`. Isabel stores each render call's `tool_use_id`, and when a `task_notification` arrives with the same value she displays its `resource_links` there. The field is optional, so her code also handles notifications without it.